# How to prepare a polyglot codebase for user profile calls

On Claude Models on Google Cloud (Anthropic managed), user profile calls need either a recent SDK client or the organization-level base URL. Follow these steps before enabling them.

**Step 1: list the operations you need.** Create, retrieve, list and update are supported. Delete is not listed in the docs for this platform.

**Step 2: compare each service's SDK against the first working version.**

| SDK | Minimum version | Behavior of earlier versions |
|---|---|---|
| Python | 2.3.0 | Calls go to the workspace URL and fail |
| Java | 3.3.0 | Same |
| PHP | 1.3.0 | Same |
| TypeScript `@anthropic-ai/google-cloud-sdk` | 1.1.1 | Same |
| C# `Anthropic.GoogleCloud` | 1.0.1 | Same |
| Go | 2.3.0 | Only `client.Beta.UserProfiles` exists |
| Ruby | 2.3.0 | Raises `NotImplementedError` |

**Step 3: upgrade.** Move to the latest SDK client, which clears every minimum above.

**Step 4: handle services that must stay pinned.** Call the organization-level base URL for their user profile requests instead of relying on the old client.

**Step 5: separate version problems from platform limits.** An upgrade fixes user profiles, but it does not add tooling that the platform lacks. For self-hosted sandboxes, which are in beta here, the SDK worker helpers and the `ant beta:worker` command are unsupported. A service that needs a sandbox worker must implement its own against the Environments Work endpoints.